Diffs and code blocks in Claude Code can be shown without syntax highlighting by using `syntaxHighlightingDisabled`. Interface colors, from a built-in theme or a custom one, are selected with `theme`. Mouse-wheel acceleration in fullscreen rendering can be switched off through `wheelScrollAccelerationEnabled`, while the choice between the classic renderer and the fullscreen one is made with `tui`. Every one of these is accepted in `~/.claude/settings.json`, `.claude/settings.json`, `.claude/settings.local.json` and managed settings.